**Three Misconceptions About Win Rates in Claude Evals**

A win rate comes from pairwise blind comparison. A judge model reads an input and two candidate outputs from a Claude app, typically the current system's and a baseline's, and selects the better one, optionally guided by a short rubric.

**"Two absolute scores give the same information."** A team comparing v1 and v2 of a product-description prompt might score each version alone and subtract. With fuzzy quality criteria, the head-to-head method tends to be more accurate, since judges handle "which of these two is better" more dependably than they locate a lone output on an absolute scale. Inherently comparative questions, such as v1 against v2 or a model migration, are the natural home of pairwise grading.

**"A win rate near 100% means the old reference should be swapped out."** When a variant wins almost every case against the frozen reference, which is the set of baseline outputs saved to disk, the metric can no longer separate good variants from better ones. The remedy is to freeze that variant's outputs as a second reference while keeping the first. Subsequent rounds report two win-rate columns, one per reference.

**"A high win rate proves that the whole set of outputs improved."** The judge decides case by case and never views the outputs as a collection. If all product descriptions drift toward one template, each can still beat its baseline counterpart, and this cross-case mode collapse goes undetected. An app exposed to that risk should run a programmatic or set-level diversity metric next to the judge.